Can a follow-up question go to Claude in the same turn as an async tool's late result? In the Claude Messages API it can, and so can an image, provided that the `user` message begins with its `tool_result` blocks and the question or image comes after them. A late result here is a `tool_result` for a call that already received a `status: "running"` result. With the question or image placed first, or in a `user` message directly before (the API merges the two), the request returns the 400 error `` `tool_result` blocks must come before other content ``.